# How to add a skill to a Claude plugin

A skill is a set of instructions, stored in a `SKILL.md` file, that Claude loads when a task calls for it. Skills in a Claude plugin load in chat, Cowork, and Claude Code.

**Step 1: Create the folder.** Give the skill its own folder under `skills/` and name the folder exactly as the skill's `name` field. A skill named `file-expense` goes in `skills/file-expense/`.

**Step 2: Write the frontmatter.** Claude uses `description` to decide when to load the skill, so list the situations a user would be in.

```markdown
---
name: file-expense
description: File an expense report. Use when the user mentions a receipt, reimbursement, or expense, or asks to submit spending for approval.
---
```

**Step 3: Move detail into supporting files.** Material too detailed for `SKILL.md` goes into folders inside the skill folder. Use `references/` for documentation that Claude reads when needed, `assets/` for templates, images, and data files, and `scripts/` for code.

**Step 4: Mention every supporting file.** The mention in `SKILL.md` is how Claude knows when to load a file. A line such as "Pick the category from `references/categories.md`" does the job.

**Step 5: Refer to scripts through `${CLAUDE_SKILL_DIR}`.** Suppose `scripts/total.py`, beside `SKILL.md`, sums a CSV file of receipts:

```python
import csv
import sys

with open(sys.argv[1], newline="") as f:
    total = sum(float(row["amount"]) for row in csv.DictReader(f))
print(f"{total:.2f}")
```

In `SKILL.md`, write its path under that variable:

```
python3 ${CLAUDE_SKILL_DIR}/scripts/total.py receipts.csv
```